`include_default` is an optional boolean query parameter accepted by List Workspaces (`GET /v1/organizations/workspaces`), an endpoint of the Claude API's beta organization API. It determines whether the organization's default Workspace is part of the response. Because it defaults to `false`, the default Workspace is absent unless the request sets the parameter to `true`.

```bash
curl "https://api.anthropic.com/v1/organizations/workspaces?include_default=true" \
    -H 'anthropic-version: 2026-10-21' \
    -H "Authorization: Bearer $ANTHROPIC_API_KEY"
```